Volunteers at a community radio station can all get a token from the station's identity provider, but only producers and two technicians should use the show-notes agent on its self-hosted Claude Managed Agents server. The developer has been checking names against a spreadsheet.

The provider's entry in `auth.issuers` can handle this. A signed-in caller receives one of three roles: `admin`, `developer`, or `user`. The role comes from `roles`, a list of `group` and `role` pairs, or from `default_role`, which covers callers whose groups match no pair. Neither field has a default, and each entry must set one or both.

```yaml
    roles:
      - group: technicians
        role: admin
      - group: producers
        role: user
```

The station leaves `default_role` out. That field is right only when everyone who can obtain a token for the entry's audience should have access, and the other volunteers shouldn't.